**Q: First day on a new team, huge repo, no idea where anything is. How do I get Claude Code to orient me?**

Change to the project's root directory, replacing `/path/to/project` with the path to your project, and start Claude Code there:

```bash
cd /path/to/project
claude
```

Your first prompt should ask for the high-level picture:

```text
give me an overview of this codebase
```

After reading the overview, dig into specific components with follow-up prompts like these three:

```text
explain the main architecture patterns used here
```

```text
what are the key data models?
```

```text
how is authentication handled?
```

The sequence for a quick overview with Claude Code is project root, `claude`, a request for an overview, and then targeted questions about architecture, data models and authentication.